Client features in the Model Context Protocol (MCP) are features that an MCP client provides to an MCP server. A client is the component that a host application uses to communicate with one server, and its role goes beyond making use of the context that servers supply. Elicitation, through which a server asks the user for specific information during an interaction, is one such client feature. Features of this kind allow server authors to build richer interactions.